To recognize the same Anthropic rate-limit group across several organizations, a Terraform configuration cannot use the entry's identifier, since each organization has a different one. The group carries a second identifier that every organization shares and that never changes. It is opaque, and the documented example is `rlg_01VPTCmyiu5ZLsWkcxYG2pY8`. The public beta Anthropic Terraform provider exposes it as the group's `id` in the `anthropic_rate_limits` data source, for instance `items.group.batch.id`.

```hcl
data "anthropic_rate_limits" "batch" {
  group_type = "batch"
}

output "batch_group_id" {
  value = data.anthropic_rate_limits.batch.items[0].group.batch.id
}
```